**When Claude Code holds the rules in your local settings file**

Tracking the local settings file in git, or making `.claude` a symlink, causes Claude Code to regard that file as repository-supplied, not personal. Its rules then wait until the folder is trusted. Without either condition, the file counts as yours, and its allow rules and additional directories normally need no workspace trust. The file in question is `.claude/settings.local.json`.